Among its key takeaways, the Claude Academy lesson "AI's impact and your discipline" states that AI Fluency amplifies rather than replaces disciplinary expertise. Disciplinary expertise, in this lesson from the teaching AI Fluency course, means understanding a field's core values, methods, and ways of thinking. The takeaway presents AI Fluency as something that strengthens the knowledge an educator has of the subject, and not as a substitute for it.